`claude -p` sessions do not support MCP skills, the skills that an MCP server provides alongside its tools in Claude Code. Two other session types have the same limit: Claude Code GitHub Actions and the Agent SDK. Supported places include an interactive terminal session, the VS Code extension, and local sessions started in the Desktop app, provided the sign-in, model, and connection requirements are met.